**Q: My Claude Managed Agents workflow run ended `completed`. That means every agent in it succeeded, right?**

Not necessarily. In Claude Managed Agents (beta), a workflow run executes a program that runs many agents. When one of them fails, the server usually gives it one more try on a new thread, and the run's other agents carry on meanwhile. After a second failure the program has a choice: handle the failure, or let it end the run.

A run whose program handled a failure can still finish as `completed`, so that status alone doesn't prove that all agents succeeded. To find out, instruct the agent that your session runs to report what failed.